**Partial restore versus no restore in Claude Code**

Restoring code to a checkpoint in Claude Code can fall short in two ways. When nothing at all is restored, you get an error, `No files were restored`. When Claude Code passes over certain tracked paths, neither writing nor deleting through them, those files stay as they were and you get only a warning, `Restored the code, but skipped N files`. Both messages come from the `/rewind` command.